`rake typecheck` is the task that anthropic-sdk-ruby's CLAUDE.md tells contributors to run in full whenever the `sorbet` version in the lockfile moves. Any problems in `rbi/`, the directory of Sorbet signatures for the Anthropic SDK for Ruby, are to be fixed in the same PR. The reason given is history: Sorbet upgrades have before turned previously valid `.rbi` output into errors for downstream users of Tapioca.

```sh
rake typecheck
```